Seventeen tools make up the full list for one agency management connector on the Claude marketplace, and eight of them fall outside its resource and report groups. Three of those eight are named for searching: `search_organization_data`, `search_project_data` and `search_records`. The other five are `get_current_person_and_organization`, `load_skills`, `perform_action`, `productive_domain` and `read_file_from_url`. The connector with this tool set is Productive.